**BEES at Brian Impact Foundation: what does it stand for?**

BEES is short for Benevolence Enhancing Expert System. It is a platform built by project director Soomin Syd Kim's team at Brian Impact Foundation, a nonprofit that supports individual innovators through fellowships. According to Anthropic's customer case study, BEES uses Claude to turn massive amounts of data into an easy-to-read summary about potential fellows. The team had two goals when it turned to generative AI: to expand the pool of fellowship applicants, and to assess each candidate more thoroughly.